Claude Opus 5.5 working without subagents marked both extremes of Anthropic's 134-task coding benchmark on Claude Managed Agents (October 21 to 23, 2026). At `medium` effort it passed the most attempts and spent the most: 72.1%, $4.78 USD per attempt and $6.63 USD per passed attempt. At `low` it passed the fewest and spent the least: 63.0%, $1.84 USD and $2.92 USD. Dropping to `low` cut cost 62% (95% interval 59% to 64%) and passes by 9.1 percentage points (5.0 to 13.3).